A new bundle is the way to restrict a Claude Tag credential by path or HTTP method before any Slack channel can use it. A bundle is a named set of access that applies nowhere until places are chosen for it. The admin adds the connector to the new bundle, selects **Edit** from the menu on the connector's row under **What's in it** to narrow the credential, and adds the bundle's places last.